WAG stands for workload authorization grants, one piece of agent identity in Claude Managed Agents. With WAG, an agent reaches an OAuth-protected MCP server under an identity of its own, so the call is made as the agent and not as the developer who built it. The developer never creates, stores or rotates a token or secret for that access. The mechanism is based on the Workload Authorization Grant draft specification, published on the IETF datatracker as `draft-carleton-workload-authz-grant`. It is a Claude API beta that organizations get by request.